Two history teachers record a podcast on camera. The raw file starts with several minutes of small talk before the show begins, has flubbed lines they repeated, and lacks their theme tune.

For raw recordings like this, the Descript plugin for Claude includes edit-podcast-recording. According to the plugin's Claude marketplace listing, it turns a raw podcast or interview into a finished episode. It removes filler words, retakes, and pre-show chatter, and it adds the user's intro, outro, or music. The teachers' small talk is pre-show chatter, their repeated lines are retakes, and their theme tune is the music to add. Video shows also get speaker cuts, which applies to them because they film the show. They describe the episode they want in Claude, where Descript, a video and podcast editor, is directed.